An online furniture shop wants a manager to sign off before its agent changes a product's price through the shop's own code. The developer needs to know what to send after the manager clicks yes or no.

In Claude Managed Agents (beta), a call to a custom tool, one the client executes, arrives as `agent.custom_tool_use`. An `evaluated_permission` of `"ask"` means a decision is needed. The client reports that decision in a `user.tool_confirmation` event, whichever way it went. Only after an approval does it run the tool and send a separate `user.custom_tool_result`. In TypeScript, where the developer writes `approvedByUser` and `callTool`:

```typescript
const approved = await approvedByUser(event.name, event.input);
await client.beta.sessions.events.send(session.id, {
  events: [
    { type: "user.tool_confirmation", tool_use_id: event.id, result: approved ? "allow" : "deny" },
  ],
});
if (approved) {
  await client.beta.sessions.events.send(session.id, {
    events: [
      {
        type: "user.custom_tool_result",
        custom_tool_use_id: event.id,
        content: [{ type: "text", text: await callTool(event.name, event.input) }],
      },
    ],
  });
}
```

A rejected price change gets the confirmation only.